A DevOps engineer wants to register an agent's MCP server token from a shell step in her deployment pipeline, using plain curl, and needs the exact address and headers.

The Create a Credential endpoint of the Claude API's Managed Agents beta stores a credential in a vault. The request is a POST to `https://api.anthropic.com/v1/vaults/$VAULT_ID/credentials`, where `VAULT_ID` identifies the vault. This curl call sends four headers: the JSON content type, the API version `2026-10-21`, the beta name `managed-agents-2026-04-01`, and the API key as a bearer token in `Authorization`.

```bash
curl https://api.anthropic.com/v1/vaults/$VAULT_ID/credentials \
    -H 'Content-Type: application/json' \
    -H 'anthropic-version: 2026-10-21' \
    -H 'anthropic-beta: managed-agents-2026-04-01' \
    -H "Authorization: Bearer $ANTHROPIC_API_KEY" \
    -d '{
          "auth": {
            "token": "bearer_exampletoken",
            "mcp_server_url": "https://example-server.modelcontextprotocol.io/sse",
            "type": "static_bearer"
          }
        }'
```

Claude Platform on AWS and Google Cloud use different URLs and authentication for the same call.